The README for clinical-trial-forecast, a Claude Science skill in the anthropics/life-sciences repository that estimates a registered trial's probability of success, carries this warning: "Text in your files can steer the agents." The files in question are the user's own inputs, such as ClinicalTrials.gov records, papers, protocols, analysis plans and regulatory reviews. The README gives two precautions in response. Users should supply sources they trust, and they should check claims against their sources.